A travel-planning bot on Claude Haiku 5.5 shrinks long itineraries by summarizing early turns and resending the latest ones verbatim. Those latest turns fail preserved thinking, the Claude API check that each `thinking` block's `signature` still matches the history before it. The developer isn't using the `compact-2026-09-04` beta and asks what remains.

Four options apply to this keep-tail scheme, and equally to background compaction that swaps a summary in later:

1. Use server-side compaction or context editing where the product can. The check compares the conversation as sent, so the API's own threshold compaction and context editing never count as edits.
2. Use simple compaction: send the summary plus the new turn and replay nothing older.
3. Keep the scheme and strip thinking from retained turns in a deterministic, recorded way.
4. Keep the scheme and send `drop_block`, which drops the mismatched blocks.

Measure whichever scheme stays and record the decision.